**How strict can our organization-wide EFS rules get?** *Ideally I'd say "bring a customer-managed key, any registered one," but insist on one exact bucket.*

Both styles of rule exist. In Enterprise Frontier Safeguards (EFS), which is in beta on Claude Platform, the **Policy for new workspaces** offers these controls:

- **Anthropic Human Review:** require that it's on or require that it's off, under **Who reviews flagged cases?**
- **General requirements:** require customer-owned storage (your own bucket) or a customer-managed key (one you create in your own key management service and register with Anthropic).
- **Named resources:** name a specific bucket or key that new workspaces use.

Add the bucket and register the key before requiring them. Otherwise no one can create a workspace that keeps Sealed Safety Data, which is the encrypted prompts, responses, and model reasoning.